Two weeks into a new job, a site reliability engineer is asked to find a problem in his company's Sumo Logic logs. He doesn't yet know how the data is divided up or which fields his colleagues have defined, so any search he writes is a guess.

With the Sumo Logic plugin for Claude, Claude can look these things up first. The plugin can discover partitions, custom fields and field extraction rules, and the purpose is to build targeted queries. Each kind has its own tool:

```
discovery___listPartitions
discovery___listCustomFields
discovery___listExtractionRules
```

The first lists partitions, the second lists custom fields, and the third lists field extraction rules. After seeing what his environment contains, he can ask for a search aimed at the right partition and fields, which the plugin runs with `log-search___runLogSearch`.